**Briefing: answering read-only questions about a TRES Finance organization**

*Subject.* The TRES Finance plugin for Claude Code includes a skill named tres-settings-management. Besides changing configuration, it tells Claude how to answer questions about existing settings through the TRES MCP GraphQL API, and how to present what comes back.

*Disabled platforms.* For a request such as "Show me which platforms are disabled", the instruction is to execute `admin { disabledPlatforms }`. A platform is a blockchain or exchange. Claude lays the output out as a clean list and, when the results are numerous, groups them by chain family.

*Pricing source.* "What pricing source is configured?" is answered from the organization settings, which apply to the whole org:

```graphql
admin { organizationSettings { pricingApiSource peggedStableCoinsToFiat { assetName currency } pricingApiSourcePerAsset { assetName pricingApiSource } } }
```

The reply is meant to cover the default source first, then any per-asset overrides, then the stablecoins that are pegged. Each pegged entry carries an `assetName` and a `currency`, and each per-asset entry carries an `assetName` and a `pricingApiSource`.

*Empty platform results.* The top-level `platformSettings` query returns only platforms and accounts that have explicit overrides. An empty result is therefore expected in some cases, and the skill's error table calls it normal. It signals that the platform has no custom overrides and is running on defaults. Claude's task in that case is to explain that defaults apply.